**Q: I do AI alignment research and want to use the Claude API for it. The access info I've seen is written for organizations building with the API. Is there anything meant for researchers like me?**

Yes, look at the External Researcher Access Program. It is the route for alignment researchers who are interested in accessing the Claude API for AI alignment research purposes, which matches what you describe. The Claude Help Center article "What is the External Researcher Access Program?" explains more about getting API access this way.

The guidance you saw describes the general path: organizations interested in building with the Claude API create a Claude Console account, where they create API keys, add users, set up billing, and use the Workbench. Access to the Claude API is subject to Anthropic's Commercial Terms of Service.